Testers of a stargazing app say that the new build "hangs" after they ask what's overhead tonight, yet the developer's logs show that the candidate Claude model starts responding sooner than the old one. Both observations can be true.

The logs record time to first token (TTFT), the wait until the model's first token. Testers experience time to first visible output, the wait until something appears on screen. When comparing Claude models, these two can diverge: a model that thinks before its first output gives a later first visible output even with a shorter TTFT.

For the stargazing app, TTFT alone can't settle the choice. The developer should record when visible output begins for each candidate, and compare the models on an eval in seconds per completed task, with output tokens per task alongside.